Sofia wants to paste a single command into a bug report so that a teammate can repeat the exact call she made to their MCP server's room search tool.

The MCP Inspector's command-line mode does this. After `--cli` and the command that starts the server, she adds `--method tools/call`, names the tool with `--tool-name`, and gives one `--tool-arg` for each input. This call asks a Python server for a room for six people at 10 a.m. on March 2, 2027:

```bash
npx @modelcontextprotocol/inspector --cli python path/to/server.py \
  --method tools/call --tool-name find_available_rooms \
  --tool-arg day=2027-03-02 --tool-arg hour=10 --tool-arg people=6
```

The Inspector sends that one request and prints what the MCP server sends back, which is the same result Claude would get from the call.